**Decision Guide: A weinc.app Address or Your Own Domain with Instant Website by WeInc**

Anyone building a site through Instant Website, WeInc's plugin for Claude, has a choice of web address. The choice determines whether a paid plan is involved.

*In either case, an account is required.* Instant Website needs a WeInc account, and creating one is free at the point where Claude asks the user to sign in.

*If the weinc.app address is enough,* making the site and putting it live there costs nothing. The tools involved are `instant_website`, which makes the site, and `publish_website`, which puts it live.

*If you want your own web address,* a paid WeInc plan is needed, because your own domain is part of such a plan. Claude can help in two ways. For a name you have in mind, it checks whether that name is free, using `check_domain`. For a domain you already own, it makes the connection with `connect_domain`.

*What every site has.* A contact form is included on all sites made with the plugin. Call and WhatsApp buttons are added when you give your numbers. When a visitor sends a message, it is emailed to you and also kept in your WeInc account.

Four further tools bring the plugin's total to eight: `read_website` and `edit_website`, which change the words on a site, along with `my_websites` and `website_details`.